**Is there any cap on `budget_tokens` with interleaved thinking?**

*I'm using extended thinking on the Claude API with the `interleaved-thinking-2025-05-14` beta, which lets Claude think after tool results. I assumed that removed the budget limit, so I set a huge number. Why did the request fail?*

A ceiling still applies: the model's context window. With the interleaved thinking beta, a `budget_tokens` value larger than the context window produces a 400 `invalid_request_error` that reads:

```text
`thinking.budget_tokens` should not exceed maximum possible tokens in the context window.
```

Bring the budget down to the size of your model's context window or below it. The error about `max_tokens` needing to exceed the budget is a separate one, raised when interleaving isn't in effect.